Guessing a thinking token count ahead of time is unnecessary on Sonnet 4.6+, Opus 4.6+ and Fable / Mythos 5/5.1/5.2. These models can judge for themselves when thinking is called for and how much to do. That behavior is adaptive thinking, the recommended mode from Claude 4.6 on. When updating Claude API Java code, replace the `ThinkingConfigEnabled` budget with `ThinkingConfigAdaptive`:

```java
// before, on models older than 4.6
.thinking(ThinkingConfigEnabled.builder().budgetTokens(N).build())

// after
.thinking(ThinkingConfigAdaptive.builder().build())
```